**Telling which customer a Managed Agents grant comes from**

To learn which organization runs the agent behind a token request, an authorization server looks at an Anthropic URL such as `https://identity.anthropic.com/issuers/iss_abcdefghijklmnopqrstuv`. Claude Managed Agents uses a unique one for each customer, and its final ID is opaque. In a workload authorization grant, the JWT that identifies the agent and its organization, Anthropic puts the full URL in the `iss` claim and repeats only the ending ID in `tenant`. The feature is in beta, with access on request.